**The recommended first step for trying MCP**

For a first try of the Model Context Protocol (MCP), Anthropic's advice from October 31, 2025 is to look for something that can be used immediately rather than building anything. A user opens Claude, looks through the integrations on offer and clicks one to add it, which gives Claude instant access to that tool, database or application. These pre-built integrations are called Claude Connectors.